**Q: Say a teacher wants a different exit ticket after the packet is built. Where does the k12-lesson-plan-creation skill make that edit?**

In `lesson.json`, first. That file is the lesson's common baseline, and Anthropic's skill directs Claude to begin a revision with targeted edits to it. Content registered in `shared` is edited there, once, and every document that pulls it follows identically. The skill lists the kinds of content involved: a problem, a source, the exit ticket, vocabulary, look-fors, and the context's numbers. So a new exit ticket is changed in `shared` a single time, and each document that pulls the exit ticket carries the same new version.